**Reviewing a pull request that hardcodes `claude-mythos-5`. Before I approve, what explains Claude's model naming scheme?**

Read "Model IDs and versioning" on Claude Platform, at https://platform.claude.com/docs/en/about-claude/models/model-ids-and-versions. Naming for Claude models involves three things: model IDs, aliases, and pinned snapshots. That page explains how each of them works.

As for the string in the pull request, `claude-mythos-5` is the model ID, meaning the identifier for Claude Mythos 5, on the Claude API. The same ID is used on Microsoft Foundry and on Claude Models on Google Cloud, both Google managed and Anthropic managed. Amazon Bedrock differs and uses `anthropic.claude-mythos-5`, so confirm which platform the code targets. Also confirm that your organization has access, because Claude Mythos 5 requires verification through one of Anthropic's verification programs.